**Attached to a background session, but Claude Code still refuses the command**

Attaching a terminal didn't help on some Claude Code versions: `/install-github-app`, the `/mcp` settings list, and MCP server authentication actions stayed refused in a background session. The ways out are upgrading or using a regular `claude` session for the command. In v2.1.213 through v2.1.215, the commands worked with a terminal attached. The affected range was v2.1.208 through v2.1.212, where the refusal had wording such as `Can't open MCP settings in a background session`.